Reviewing an account health summary from Claude Cowork is easier when the draft already follows your structure and voice and points out its own weak spots. The uncertain parts get marked if the prompt includes the line "flag anything you're not confident about", and those are the places to check first. The structure and voice come from a sample you like, saved in the working folder for Cowork to match.